**Recognizing a successful memory store deletion**

A JSON body shaped like this one, arriving with HTTP status 200, means that the Claude API deleted a memory store:

```json
{
  "id": "id",
  "memory_store_id": "memory_store_id",
  "type": "memory_store_deleted"
}
```

Both ID values shown here stand in for the store's `memstore_...` identifier, and `memory_store_id` is the one to read because `id` is deprecated. The body is the success response of `DELETE /v1/memory_stores/{memory_store_id}`, the beta endpoint named Delete a Memory Store.